**The invitation email link for a Claude artifact**

The link in a Claude artifact invitation email stays useful after the first visit. When someone invites you by email (a beta feature) to an artifact, which is a piece of work made with Claude such as a doc or a sheet, you accept the invitation once. To return later, you open that same link again. A bookmark on the artifact is the other way back. Accepted invitations don't expire, although your access ends right away if someone removes you, and it also ends if the artifact is deleted.